**Earlier validation through a second method**

Confirming sooner that a cell type exists, and gaining biogeographic context for it, are the two benefits that Anthropic's Bio-Research plugin attributes to running spatial transcriptomics alongside scRNA-seq (single-cell RNA sequencing). The pairing illustrates a general move: a second method runs in parallel with the first to reduce the risk in the central assumption of a project. The plugin's risk assessment skill names this strategy "Add Complementary Approaches".